**Reading `outcome.error.error.type`**

`outcome.error.error.type`, where `outcome = result.result`, is the Python SDK path to the kind of error on an `errored` result from the Claude Message Batches API. It guides the retry. `invalid_request_error` signals a validation error, so the request body has to be fixed before it is sent again. Treat every other value as a server error and retry the request directly.

```python
import anthropic

client = anthropic.Anthropic()

for result in client.messages.batches.results("msgbatch_01HkcTjaV5uDC8jWR4ZsDV8d"):
    outcome = result.result
    if outcome.type == "errored":
        if outcome.error.error.type == "invalid_request_error":
            print(f"Validation error {result.custom_id}")
        else:
            print(f"Server error {result.custom_id}")
```